**Giving the go-ahead or changing course before a Claude Science analysis**

Suppose Claude has proposed how it will tackle a long analysis in Claude Science, the plugins and interactive viewers available inside Claude. If the proposal looks right, your approval is what lets Claude begin. When something is off, two options remain: describe the changes you want to Claude, or make the edits directly on your own. The proposal you are approving, revising or editing is called a plan, which Claude may present before lengthy work or a decision that is yours.